**Q: I thought structured outputs guaranteed a schema match every time. Can Claude still return something that doesn't fit my JSON schema?**

Yes, though it's rare. Structured outputs on the Claude API let you supply a JSON schema for the response or mark a tool as strict, yet an occasional response might not match that schema. On models later than Claude 5.5, the API can flag such a response through its stop reason, the `stop_reason` field that says why generation ended. The value to look for is `schema_enforcement_failed`.

Build the check into your code: parse JSON output only when `stop_reason` is `end_turn`, and read a strict tool's input only when it's `tool_use`. Under any other stop reason, `schema_enforcement_failed` included, the output might not match your schema.